`com.anthropic:anthropic-java-vertex` is the Anthropic Java SDK dependency for Claude Models on Google Cloud (Google managed). It provides `VertexBackend`, which is created with either `VertexBackend.builder()` or `VertexBackend.fromEnv()`. The `fromEnv()` form reads two environment variables, `CLOUD_ML_REGION` and `ANTHROPIC_VERTEX_PROJECT_ID`, and it uses Application Default Credentials. The artifact is installed alongside `anthropic-java`, and the backend is passed to the client builder:

```java
AnthropicClient client = AnthropicOkHttpClient.builder()
    .backend(VertexBackend.fromEnv())
    .build();
```